Starting a net gain or loss calculation or generating a token or account report from Claude is done with tools in the Breezing connector for crypto accounting. The tool `ngl_calculate` matches the first task, while `reports_create_token` and `reports_create_account` match the two report types. Breezing's tool list in the Claude marketplace also shows a third report tool, `reports_create_explorer_balances`, together with the balance tools `balances_calculate` and `balances_get`.